A reliability engineer wants to know what keeps stopping a packaging line, but operators have logged most stoppages under the catch-all reason. She expects the morning report to tidy that away.

The morning-plant-pulse skill in Anthropic's Claude for Manufacturing plugin does the opposite. Among its edge cases, it lists reason codes that are heavily "Other" and calls this a coverage problem. The skill treats that problem as a finding of its own, not something to smooth over. The overnight report ranks downtime both by minutes and by frequency, and when "Other" dominates the reason codes, it reports that fact as well. The engineer sees plainly that much of the downtime carries no specific reason.